# Decision guide: which webhook TTL should an MCP server grant?

A server that implements webhook delivery under SEP-3415 (the MCP Events Extension proposal, created 2026-10-05, status Final) decides how long each `events/subscribe` subscription lives. The client suggests a time to live (TTL) in `ttlMs`, and the server states its grant in `refreshBefore`. The grant is the server's resource-control knob, because it determines how long state must be held and who cleans it up.

**Grant short TTLs for in-memory soft state.** Subscriptions that clients stop refreshing expire on their own. A server whose subscribers are all short-lived, such as a coding agent following a single CI run, can reasonably cap grants at minutes to an hour.

**Grant up to about a day for most deployments.** The recommended finite range runs from a few minutes to about a day. Refresh traffic scales as O(1/TTL) and is negligible at any reasonable value, while storage and slower reclamation of abandoned subscriptions scale as O(TTL). The range is guidance and not a ceiling: a client may suggest more, and a server MAY honor it. A server that grants long TTLs should store subscription state durably enough to keep the promise.

**Treat longer needs as no expiry.** A subscription that must outlive about a day is better modelled as an explicit `ttlMs: null` request than as a very long finite TTL. Granting it (`refreshBefore: null`) brings obligations:

- The client is not expected to refresh or unsubscribe, ever.
- The server MUST persist the subscription across restarts, because a client that never refreshes would never notice a silent loss.
- Expiry no longer removes orphans or dead endpoints. The server MAY drop the subscription after sustained delivery failure over a window that it defines, and it SHOULD attempt a `terminated` envelope when it does so.